**Must I retype the file paths every time I run `ant apply`?** *Beginner question. I've edited three files and added a new memory store.*

For the three edits, no paths are required. `ant apply` keeps Claude API resources in sync with files, and its lockfile, `claude-lock.json`, records the resource each file created. Run with no arguments, the command reconciles every file that lockfile tracks:

```bash
ant apply
```

Your new memory store file isn't tracked yet. At a terminal, `ant apply` lists untracked resource files under the lockfile's directory and offers to add them. That offer depends on having a terminal: in CI, a bare `ant apply --yes` skips a newly added file, so name the project directory with `ant apply --yes .` there.